A nonprofit's operations lead, Adaeze, asked her staff to set up a passkey for confirming sensitive actions in their Claude accounts. She has been tracking progress with a spreadsheet where people tick their own names, and she doubts it is accurate.

The Claude Compliance API can replace the honor system. Its activity feed includes `step_up_credential_enrolled`, recorded when a user enrolls a passkey for confirming sensitive actions on their account:

```
GET /v1/compliance/activities?activity_types[]=step_up_credential_enrolled
```

Every such activity has a `credential_id` string that identifies the enrolled credential, in a form like `"sucr_..."`, and an `actor`. Adaeze can list the enrollments from those two fields. To avoid missing any, she continues paging until `has_more` is `false`, since a page can hold fewer than `limit` activities while more remain.